**Briefing: Claude for Outlook leaves public beta**

**What happened.** Anthropic announced in its Claude changelog that Claude for Outlook is out of public beta and generally available. The release covers all paid plans.

**What the product is.** Claude for Outlook is the Claude add-in for a user's Outlook inbox and calendar. It appears as a Claude pane inside Outlook, beside the email the user is viewing.

**Where it fits in Microsoft 365.** There are four Claude add-ins for Microsoft 365. According to Anthropic's announcement, the general availability of the Outlook add-in brought all four of them to generally available status.

**What changes for people who already use it.** Anthropic states that existing users of the add-in don't need to do anything. Three things work as they did in beta:

- installs,
- permissions,
- Microsoft admin consent.

A person who was using Claude for Outlook during the public beta therefore has no step to complete because of the change in release status. For an administrator, the relevant point is the third item: Microsoft admin consent for the add-in operates under general availability the same way it operated during the beta.